**I want a colleague to see exactly which fields my agent edit will change. Do I have to apply it first?**

You don't. Add `--dry-run` to `ant apply`, the `ant` CLI command (version 1.30.0 or later) that syncs Claude API resources with files:

```bash
ant apply --dry-run agents/summarizer.md
```

The flag prints the detailed plan and exits without changing anything. For a file whose resource doesn't exist yet, the plan lists the fields of the new resource. For a resource that already exists, it gives a field-by-field diff of the update. This is the same detail that you get by answering `d` at the interactive approval prompt, so your colleague sees what a real run would propose.